Signing up a volunteer through a food bank's Claude shift coordinator saves a database record and sends a confirmation email. To keep the eval harmless, the developer mocked nearly everything, including the tools and the prompt assembly.

That goes too far. The claude-api skill calls for a thin test-mode wrapper around the app's entry point that mocks only dependencies touching production: DB writes, outbound emails and external side effects. Everything else stays real, so retry logic, tool wiring and context assembly are still tested. For this app, the database write and the confirmation email get mocked.

An alternative is to hit the real production API or endpoint with test or mock user IDs. The real code path runs, and the activity is attributed to a test account that is isolated and easy to clean up. Either way, repeated runs must be safe.